A Working Group (WG) is one of two types of collaborative group in the Model Context Protocol (MCP) project, the other being the Interest Group. Working Groups produce concrete deliverables: Specification Enhancement Proposals (SEPs), reference implementations and code. Active contribution is expected of the people who take part. This definition comes from SEP-2149, "MCP Group Governance and Charter Template", created on 2025-01-15. Because that proposal is Final, it preserves the design as accepted and leaves out any later changes.